`claude-fable-5` and `claude-mythos-5` are the model IDs of Claude Fable 5 and Claude Mythos 5, both launched on June 9, 2026. Anthropic described Claude Fable 5 at that time as its most capable model open to all customers, while Claude Mythos 5 was for Project Glasswing participants. The two shared a 1M token context window by default, 128k max output tokens, and always-on adaptive thinking. Claude Fable 5 came with a condition: it required 30-day data retention and was not available under zero data retention.